Receiving `{"type": "not_sent", "reason": "not_enabled"}` where a file was expected tells an Inference hooks AI security server that **Send file content** is off. The result of Anthropic's label search still arrives, for instance `type` `found` with a `labels` list whose `mip` entries (Microsoft Purview Information Protection labels) give `label_id` and `entra_tenant_id`. Both objects are guaranteed in the `file` object of a file frame, which Claude Enterprise organizations get through file checks, a beta feature. Their names are `content` and `sensitivity_labels`.